Seeing a deleted end customer's `uprof_` ID on a Claude Platform workspace doesn't mean that the user profile delete failed. Workspaces that had the profile attached must be archived before the delete, and each of them retains the ID afterward. No way exists to clear the leftover value, which sits in the archived workspace's `user_profile_id` field.